**Claude Haiku 5.5 rate card: prompts up to 100,000 tokens**

The lower Claude Haiku 5.5 price tier covers prompts of 100,000 tokens or fewer. Prices are per million tokens (MTok):

| Item | Price / MTok |
| :-- | :-- |
| Input | $0.10 |
| Output | $0.50 |
| 5-minute cache write | $0.125 |
| 1-hour cache write | $0.20 |
| Cache read | $0.01 |

The three cache rows are prompt caching charges. Prompts longer than 100,000 tokens are billed at higher rates.